Round-the-clock reachability and an address on the applicant's own email domain are both demanded for one field when a company applies to Anthropic from a vendor's link. A contact on an outside domain, or one available only during business hours, doesn't meet the requirement. The field is the security contact in the Verification Portal, where companies request zero data retention or the beta Enterprise Frontier Safeguards for Claude requests sent through the vendor's product.